Proposed Agenda, section 6 of the Claude for Financial Advisors pre-meeting template, outlines a client review of 30–45 minutes in six items. Welcome and life updates take 5 minutes, markets in plain English 5 minutes, portfolio performance and positioning 10 minutes, planning opportunities 10 minutes, open discussion items 5 minutes, and action items and next meeting 5 minutes.